Sooner or later Claude may run out of useful work while a slow build, answered early through async tools on the Messages API, is still unfinished. Claude Haiku 5.5, like the other supported models, then has two moves, and neither closes the build's call, which keeps running until a later message brings its outcome. It can end its turn, for instance to reply to the user. Or it can call a tool that your application lists in `tools` and answers itself, which is the wait tool.